A wine shop owner records sales in a system that Claude has no link to, and he wants his monthly promotion plan built from it. He assumes he is out of luck because it is not QuickBooks, PayPal, Square, Shopify or Stripe.

The content-strategy skill in Anthropic's Small Business plugin calls its named connectors "the tested paths, not a wall." If an owner wants a tool that isn't connected or listed, Claude is told to offer `build-connector`. That skill checks the connector directory first and otherwise connects through Zapier. It never hand-builds against a raw API.

Once the connection exists, the tool joins content-strategy like any other optional connector, under the same approval gates. The shop owner's system could then feed the 30-day brief, with his approval still required at the usual points.